**Which apps does Claude's verified-domain connector restriction cover?**

On Claude Enterprise, "Restrict verified-domain connectors to your enterprise" applies to these connectors: Airtable, Asana, Atlassian, Box, Canva, Figma, Gmail, Google Calendar, Google Docs, Google Drive, Google Sheets, Google Slides, HubSpot, Linear, Microsoft 365, Miro, Notion, Slack, Smartsheet, Tableau and ZoomInfo.

With the setting on, only Claude accounts in your Enterprise organization can connect these services using an email address on your verified domains. Being on the list doesn't guarantee that every connection is checked, because coverage depends on the identity information each service provides. If the service doesn't share enough to evaluate the restriction, the connection is allowed.